# Code Review: Closing Workflow Runs on the Wrong Event

**Context:** a Python client for Claude Managed Agents (beta, header `managed-agents-2026-04-01`) tracks workflow runs, the background executions of multi-agent programs that the agent writes. Events are dicts parsed from JSON.

Submitted code:

```python
if event["type"] == "workflow_run.created":
    open_runs.add(event["workflow_run_id"])
elif event["type"] in ("workflow_run.error", "workflow_run.status_ended"):
    open_runs.remove(event["workflow_run_id"])
```

**Comment 1: the error event isn't the end.** A run stays open from `workflow_run.created` until `workflow_run.status_ended`, whether it's running or idle. `workflow_run.error` only reports a problem. A run that ends in error gets that event first and `status_ended` afterward with the same error, so this code removes the ID twice and raises `KeyError`.

**Comment 2: the ID can be missing.** All `workflow_run.*` events include `workflow_run_id` (`wrun_…`), but `workflow_run.error` also reports a start that the server refused. No run exists then, and the ID is null, which Python sees as `None`. That is the only case where it's null. Ports to other SDKs should test for Rust `None`, Ruby `nil`, Java `Optional.empty()`, or Go `""`.

**Comment 3: record the outcome.** `workflow_run.status_ended` is always the last `workflow_run.*` event for a run, and its `result` says how the run ended.

Suggested revision:

```python
kind = event["type"]
if kind == "workflow_run.created":
    open_runs.add(event["workflow_run_id"])
elif kind == "workflow_run.error":
    err = event["error"]
    log.error("%s: %s", err["type"], err["message"])
    if event["workflow_run_id"] is None:
        log.info("no run started")
elif kind == "workflow_run.status_ended":
    open_runs.discard(event["workflow_run_id"])
    results[event["workflow_run_id"]] = event["result"]
```

The error's `message` is safe to log. When the error carries a run ID, the revision leaves the run in `open_runs` until its ending event.